**Claude Opus 5.5 and Claude Sonnet 5.5: cost of mid-conversation changes**

Claude Opus 5.5 and Claude Sonnet 5.5 were measured by Anthropic in October 2026 on the Messages API, with one change applied to a 101,000-token conversation held in the 5-minute prompt cache. The table gives the prompt-side cost of one request in USD at list prices.

| Change | Claude Opus 5.5 | Claude Sonnet 5.5 |
| --- | --- | --- |
| System prompt edit | $0.50 | $0.25 |
| Mid-conversation system message | $0.020 | $0.010 |
| Top-level effort change | $0.41 | $0.20 |
| Per-message effort change | $0.020 | $0.010 |